Before quoting a project, a consultant who builds automations for small breweries asks one question: can her client's scripts load the keg-tracking service's key into Claude's Slack setup, or is that closed to them?

The answer depends on the client's organization. The tool for the job is the Claude Tag API, which adds, reads, updates and deletes the credentials held in a Claude Tag Bundle. Claude uses those credentials to call outside services from Slack. The API is available to Claude Enterprise organizations only, so a brewery that is not a Claude Enterprise organization cannot use it.

Her proposal should also state the release status. The Claude Tag API, credential management included, is a beta feature, and its beta header is `experimental-claude-tag-2026-10-21`.